**Q: With the old completions endpoint I printed `completion.completion` and got my answer. I assumed `message.content` from the Messages API would be the same string. How do I get plain text in the `anthropic` Python SDK?**

`message.content` holds blocks, each with a `type`, so it isn't a drop-in string. The replacement for `completion.completion` is to keep the blocks whose type is `"text"` and join their `.text` values:

```python
message = client.messages.create(
    model="claude-opus-5-6",
    max_tokens=256,
    messages=[{"role": "user", "content": "Why is the sky blue?"}],
)
print("".join(block.text for block in message.content if block.type == "text"))
```

Apply that join wherever the Text Completions code read `completion.completion`. SDK 1.x has removed the `Completion` types, so all of those reads need porting.